**What are the main risks I should have in mind before shipping an agent built on Claude's browser use tool?**

Two follow from the fact that the browser use tool (`browser_toolset_20260801`) on Claude Platform operates on live webpages.

The first is input. Claude reads what pages supply, and all of it is untrusted input, whether it arrives as page text, an accessibility tree, or a screenshot.

The second is action. Claude also acts on those pages through calls such as `left_click`, and your application carries them out in its browser. Those actions can have real effects.

Anthropic's documentation for the tool includes security considerations, and you should read them before you deploy.